**`HUMAN_PROMPT` and `AI_PROMPT` as markers of code to port**

`HUMAN_PROMPT` and `AI_PROMPT` are used with `completions.create` in legacy text-completion code. That code does not work on the `anthropic` Python SDK 1.x, so a search for either name shows which Claude API calls need rewriting against the Messages API. The rewrite also raises the question of which model the ported calls use, and the project owner decides that.